**What happens after a member clicks "request more usage"**

Clicking "request more usage" in claude.ai is how a member of a Claude Enterprise organization asks for a higher usage credit limit; no Admin API call produces such an entry. Until an admin acts, the entry is marked `pending` and usually includes the member's current effective limit and spend so far this period in a live `spend_summary`. That field comes back null when it couldn't be computed, and client code has to allow for this. The Claude Enterprise Admin API, in public beta for Enterprise plans with usage credits enabled, calls the entry a spend limit increase request.